**Q: We've committed to a certain amount of spend with Anthropic. Can any of that go toward third-party software, like Cursor?**

A portion of it can. In the Claude Marketplace, which Anthropic announced as live on September 23, 2026, customers can use part of their committed Anthropic spend to buy agents and products, meaning Claude-powered software from other companies. Cursor is among the companies that Anthropic named as examples, along with CrowdStrike, Harvey, Legora, Lovable and Snowflake. Two conditions are built into Anthropic's description: the purchase draws on a portion of the commitment, and it applies to Claude-powered software offered through the Claude Marketplace.